Consider an SDK-based support bot whose platform offers no API-side retry for refused Claude requests. Its developers have a particular backup model in mind, and they'd like a chat that switches to the backup to remain there for the following turns. Those needs (an SDK caller, no server retry, self-chosen models, and conversations that stick with whichever model replied) match client-side fallback, the beta middleware that resends refused Messages API requests from inside the SDK.